**KitScout: An Overview of the Plugin**

KitScout is a plugin listed on the Claude Marketplace at claude.com/marketplace/plugins/kitscout. Its listing describes a tool that acts before construction begins: when a user is about to build something new, KitScout researches first, weighs every route, including the route of not building at all, and asks only what the user alone knows. The listing sums up the aim with the line "Let AI look beyond the question."

Two further jobs follow from that research. According to the listing, KitScout finds and verifies the right MCP server, skill or plugin for each step of a project. It also checks the agent tools a user already has, and it does this when the user asks.

The plugin is packaged as one connector and three skills. The connector, named Kitscout, connects to mcp.kitscout.dev. The skills are before-you-build, check-my-stack and find-agent-tools.

The first of these carries the research-first idea most directly. The before-you-build skill is meant to be used before any code is written, at the point where a user asks to build or automate something new. That something can be an app, a program, a bot, a script, a pipeline or an integration. Requests that begin "make a program that..." or "how do I automate..." are the kind of phrasing the skill is intended for.